SEP-2243, the Model Context Protocol (MCP) proposal for HTTP headers on the Streamable HTTP transport (created 2026-02-04, Final), illustrates how tool arguments are encoded into `Mcp-Param-{Name}` headers. The plain ASCII value `"us-west1"` goes out unencoded. `"Hello, 世界"` is Base64-encoded because it contains non-ASCII characters, and `"line1\nline2"` is Base64-encoded because it contains a newline. The SEP is a historical record, and the current MCP specification holds the authoritative requirements.

```text
Mcp-Param-Region: us-west1
Mcp-Param-Greeting: =?base64?SGVsbG8sIOS4lueVjA==?=
Mcp-Param-Text: =?base64?bGluZTEKbGluZTI=?=
```